**Before I read any config, how many ways are there to hook a self-hosted Claude Managed Agents server up to our own model gateway, and how do I pick?**

There are four, and the deciding factor is which requests your gateway accepts:

- **Claude API requests with one long-lived credential:** keep the default `anthropic` provider and set `ANTHROPIC_BASE_URL` to the gateway's address.
- **Claude API requests with short-lived tokens, a credential in another header, or the gateway's own model IDs:** set `inference.provider` to `gateway` and `inference.gateway.format` to `anthropic-messages`.
- **Amazon Bedrock's InvokeModel format:** use `gateway` with the format `bedrock-invoke`.
- **The `rawPredict` format of Claude Models on Google Cloud (Google managed):** use `gateway` with the format `vertex-raw-predict`.

Ask whoever runs the gateway which of these describes it, and the provider and format follow from the answer.